Members of a beekeeping club share one small server, where a script turns hive-inspection notes into summaries with a Claude SDK. The current maintainer sets `ANTHROPIC_AUTH_TOKEN` to a valid token and still gets 401 `authentication_error`. Listing the environment reveals an `ANTHROPIC_API_KEY` left in a login profile by a previous maintainer, and that key is stale.

When both variables are set, the API key wins over the token. Some older SDK major versions send both headers instead. A stale key therefore fails the call even though the token is fine, and replacing the token changes nothing.

The remedy is to unset whichever variable is not meant to be used. She wants the token, so she removes the key from the profile and from her current shell:

```bash
unset ANTHROPIC_API_KEY
```

Someone who intends to use a working key would unset `ANTHROPIC_AUTH_TOKEN` instead.